Cove evaluated various large language models (LLMs) before selecting Claude for its visual AI workspace. Co-founder Stephen Chau recalled, "We were initially uncertain if LLMs could support our ambitious product vision." According to the Cove customer case study on claude.com, Claude consistently outperformed alternatives throughout the team's testing. The models Cove put to use were Claude 3.5 Sonnet and Claude 3 Haiku.